# Decision Guide: Which Claude Skill Fits an Equity Research Task?

Three of the Claude for Financial Services Skills (research preview, for Claude for Financial Services users admitted from the waitlist) suit equity research work. Choose by asking what you need to deliver.

## Are you starting coverage of a company?

Use **initiating coverage research**. It examines the business model, competitive positioning and financial performance. You receive an initiation report with an investment recommendation and price target, a detailed financial model with projections and valuation analysis, and an executive summary presentation for investment committee review. The suggested inputs are web search on key company developments, SEC filings from EDGAR, public company fundamentals from FactSet, CapIQ or Daloopa, and earnings transcripts from Aiera.

## Did a company you already cover report a quarter?

Use **Earnings Analysis**. It is built for fast turnaround and concentrates on beat/miss analysis, key metrics, updated estimates and a revised thesis. The report runs 8-12 pages (3,000-5,000 words) and includes summary tables and charts. Suggested inputs are Aiera earnings call transcripts, investor presentations from Daloopa or Aiera, and FactSet/CapIQ/Daloopa fundamentals.

## Do you need a cash flow valuation?

Use **Discounted Cash Flow (DCF) modeling**. Its models include WACC (weighted average cost of capital) calculations, scenario toggles and sensitivity tables. Three outputs come back: an Excel DCF model with cash flow projections and valuation, a sensitivity analysis of the key assumptions, and an executive summary giving the valuation range and key drivers. Suggested inputs are FactSet/CapIQ/Daloopa fundamentals, FactSet consensus estimates and broker research.

The Skills can be combined, for example by initiating coverage with the research Skill and then running the DCF Skill for valuation.